**`thinking` and `redacted_thinking` blocks in a retry**

Earlier `thinking` and `redacted_thinking` blocks need different treatment depending on how a refused Claude request is retried. Server-side fallback and client-side fallback manage them for you. In your own retry with a credit token, which redeems fallback credit, send them unchanged, since removing them fails the match. In your own retry without a token, either keep or remove them. Keep them when the fallback model can read them; some models read Claude Haiku 5.5's blocks, for instance.